A team lead opens the pull request list and finds changes that have sat untouched for weeks. Some were generated by AI with no explanation of what they do, and nobody has confirmed that they match the tickets they were meant to close.

Anthropic's customer story on Qodo, which uses Claude to review code, describes three things that bear on this. Teams using Qodo get reduced review cycles through actionable recommendations that can be applied directly, which prevents the stale and abandoned pull requests common in traditional workflows. Qodo generates clear PR (pull request) descriptions that help developers understand AI-generated code. It also ensures code compliance with ticket requirements, alongside automating initial reviews and catching behavioral issues.